A small veterinary software company had six employees and nobody with a background in machine learning. Its founder assumed that customizing an AI model was something only large firms with research teams could do. Anthropic's July 10, 2024 announcement on fine-tuning Claude 3 Haiku in Amazon Bedrock says otherwise. Fine-tuning means creating a customized version of the model from your own examples, and Anthropic describes the API for it as easy to use. By its account, companies of all sizes can innovate efficiently without extensive in-house AI expertise or resources. Anthropic's wording is: "Anyone can fine-tune models seamlessly, no deep technical expertise required." The founder's team would prepare high-quality prompt-completion pairs, let the fine-tuning API create a custom Claude 3 Haiku, and test it through the Amazon Bedrock console or API.